**Procedure after an MCP server's tools change**

*Shipped a new version of our MCP server with different tools. It's wrapped as custom tools on a self-hosted Managed Agents worker. What do I update?*

Two things, in this order. First, redeclare the tools. You can do that on the agent itself, or on an idle session by updating the agent configuration. Second, restart the worker, which is the process in your sandbox that forwards the agent's custom tool calls to the MCP server.

Both steps matter in Claude Managed Agents (beta). The declarations tell the agent which custom tools exist, while the worker reads the server's tool list only at startup, so it keeps the old list until you restart it.